Ibrahim leads trust and safety for a plugin directory and has detailed detection rules he doesn't want attackers reading in a public repository. He also wonders why the default review instructions are so short.

The `policy/prompt.md` bundled with the scan-plugins action (anthropics/claude-plugins-community) is intentionally minimal. It cites the public Software Directory Policy and Acceptable Use Policy and asks for a pass/fail verdict, without enumerating detection heuristics. The action's README advises organizations to keep a more detailed prompt in a private location, so detection logic and regression fixtures aren't published alongside the deployed scanner, and to pass it through the `policy-prompt` input. That prompt should come from a trusted ref, not from the change under review.

```yaml
        with:
          anthropic-api-key: ${{ secrets.ANTHROPIC_API_KEY }}
          policy-prompt: .github/policy/prompt.md   # repo-local, synced from private source
```